A woman who roasts coffee in a small town is launching a new blend. She needs a bag design, a few images for ads, and a short moving clip of the bag for her shop page, and she would like to do this work from Claude.

The Claude marketplace lists a plugin called Krea at claude.com/marketplace/plugins/krea that fits those jobs. The listing describes it as "Krea AI skills: generation workflows, marketing creative, product motion, and packaging design." Three of those four areas line up with her list: packaging design for the bag, marketing creative for the ads, and product motion for the clip.

The page has an "Add to Claude" link, which opens in a new tab. Below it, a "What's included" list shows the parts of the plugin.